# Identifying the Organization Behind a Claude API Key

An API key for the Claude API is associated with an organization. The Claude API has an endpoint, named Get Current Organization, that reports which one. It is an HTTP `GET` request to the path `/v1/organizations/me`, and it retrieves information about the organization associated with the API key that authenticated the call. The path contains no organization identifier, so the caller does not name the organization it wants to look up. The key that accompanies the request determines the answer.

The reply is an object called `OrganizationInfo`. It has three fields, `type`, `id` and `name`, and each one has a separate job.

The `type` field is the object type. For organizations it always holds the value `"organization"`, which is also its default. Because it does not vary, it tells a reader what kind of object arrived and says nothing about which organization it describes.

The `id` field is a string that holds the ID of the organization, and its format is UUID. A value such as `12345678-1234-5678-1234-567812345678` shows the shape.

The `name` field is a string as well, and it carries the name of the organization.

Of the three fields, `id` and `name` are the ones that describe the specific organization, while `type` is a constant label. A program that calls `GET /v1/organizations/me` to learn about its own organization therefore reads `id`, `name` or both from the `OrganizationInfo` object.